**Does it matter for cost how quickly I send follow-up turns in a Managed Agents session?**

It can. Prompt cache entries in Claude Managed Agents (beta) sessions have a default TTL, or time to live, of 5 minutes. Turns that follow one another inside that window benefit from cache reads, which lower the per-token cost. The price of a cache read differs by model, so there is no single discount figure to plan around. To see how much caching a session got, check `cache_read_input_tokens` in its `usage` object, which counts tokens read from the prompt cache.